A developer working for a furniture chain wants the store's assistant to show a room layout card. None of the ready-made product, comparison or plan displays fit, so he needs one specific to his line of business.

The commerce-ui-tools skill in the commerce-builder plugin for Claude Code describes the method: build a `PresentationExtension`, found in `commerce_common/presentation.py` of the anthropics/commerce-agents repo. It holds these pieces:

- the tool description and `input_schema`, which the model sees;
- the `payload_model`, which validates that same shape;
- the `component` name, the string that the host renders;
- the enrich hook.

The pieces follow the repo's contract, in which a component is a tool. The model's arguments carry its judgment, such as which ids to show and in what order, while the server joins every fact from records that tools returned in the session.